**Q: What URL do I hit for Claude in Microsoft Foundry? Does it change if I switch from API keys to Entra ID?**

The format stays the same under both authentication methods. Whether you send an API key or a Microsoft Entra ID token, endpoints for Claude in Microsoft Foundry follow this pattern:

```
https://{resource}.services.ai.azure.com/anthropic/v1/*
```

The `{resource}` placeholder is the name of your Foundry resource, the Azure container that holds your security and billing configuration and your Claude deployments. For a resource named `example-resource`, the pattern becomes:

```
https://example-resource.services.ai.azure.com/anthropic/v1/*
```

Write the resource name down when you provision it. Don't confuse it with the deployment name, which identifies the model instance and goes in the request's `model` parameter.